# Design note: record the platform alongside each Claude feature

**Context.** Our service may call Claude through more than one provider. Availability of models and features has differed by platform, so the design tracks the platform and date for each one. Three cases from early 2026 motivate this.

**Case 1: a retirement limited to one platform.** On February 19, 2026, Claude Haiku 3.5 (`claude-3-5-haiku-20241022`) was retired on the Claude API, where requests return an error. It stayed available on Amazon Bedrock and Google Cloud at that point. Anthropic recommends Claude Haiku 4.5 as the upgrade, and researchers can seek continued access through the External Researcher Access Program.

**Case 2: a feature launched on named platforms.** Automatic caching for the Messages API was released the same day on the Claude API and Microsoft Foundry. A single `cache_control` field in the request body makes the system cache the last cacheable block and move that point forward as a conversation grows. It removes manual breakpoint management and still works together with block-level cache control when finer tuning is needed.

**Case 3: a shared request shape.** The Messages API came to Amazon Bedrock in research preview on April 7, 2026, through the Claude in Amazon Bedrock (`bedrock-mantle`) endpoint at `/anthropic/v1/messages`. Its request shape matches the first-party Claude API, and it runs on AWS-managed infrastructure with zero operator access. The preview began in `us-east-1`, with access arranged through an Anthropic account executive; on April 16, 2026, Claude in Amazon Bedrock opened to all Bedrock customers.

**Decisions.**
- One request builder serves the Claude API and the `bedrock-mantle` endpoint.
- Automatic caching is a per-platform switch, confirmed before it is enabled.
- New work targets Claude Haiku 4.5 instead of Claude Haiku 3.5.